A banker at a two-person boutique is staring at a blank page. His client's company is going to market next week, and he needs an outline for the first letter to potential buyers.

The process-letter skill, part of the Investment Banking plugin in Anthropic's anthropics/financial-services repository, structures an initial process letter or IOI instructions in six sections. IOI means indication of interest, the first-round submission.

1. **Introduction**: a brief overview of the opportunity and the seller's objectives.
2. **Process Overview**: timeline, key dates and expected number of rounds.
3. **IOI Requirements**: what the buyer should include in its initial indication.
4. **Submission Details**: where to send it, the deadline (date and time) and the format.
5. **Confidentiality Reminder**: a reference to the NDA and data room access.
6. **Contact Information**: banker contacts for questions.